**No fallback to the ordinary token in the srt Windows sandbox**

There is no configuration that lets a sandboxed Windows command run under the sandbox account's ordinary token through the Anthropic Sandbox Runtime (srt) library, and no second attempt under a different token follows an error: a token that cannot be created, or a command failing under it, is simply reported. Calling the `srt-win` helper directly is slightly looser, since it accepts the unrestricted form unless a write grant kept between sessions exists or its absence cannot be confirmed. The library, in this alpha support, enforces its rule by always giving `srt-win exec` the `--write-restricted-token` flag.